**Our designer wants a status line during the stretch when Claude is thinking, before any tool runs. Are progress updates the right pick?**

Thinking titles fit that need, since they give a status line while Claude thinks. Progress updates cover a different moment: they are short notes written between tool calls, and they give you a status line for each step with the reasoning hidden.

Claude Platform has four mid-task options:

* **Progress updates:** per-step status with no reasoning on screen. On the Messages API, set `thinking.display` to `"updates"` and send the `thinking-display-updates-2026-08-18` beta, on a supported model such as `claude-opus-5-5`.
* **A summary of the thinking:** for showing the reasoning too.
* **Thinking titles:** a status line while Claude thinks.
* **A custom tool that sends a message:** for exact text partway through, such as code.